**What is BoardWise? I saw it in the Claude marketplace.**

BoardWise is a plugin listed on the Claude marketplace, where its tagline reads "Calm board-defense guidance for licensed pros." Technically it is an MCP server, and its listing describes it as read-only and educational. Its audience is licensed professionals who are facing a matter before a state licensing board. Claude can use it to look up response deadlines by jurisdiction, outline response letters, search BoardWise's educational guides, and surface curated resources. What comes back is general educational information, which the listing says is not legal advice.